The Code w/ Claude 2026 session "Evals for taste: Hill-climbing a slide-generation agent" concerns an eval system, that is, a system for evaluation. The session description says the system was built from real user projects and calls it rubric-driven and replayable. By the same account, it gave five kinds of signal, namely quality, cost, latency, error and token signals, in under 6 hours per model change.